**The "DON'T" list in plugin-dev's MCP authentication reference**

The MCP authentication reference in Anthropic's plugin-dev toolkit names six things that a Claude Code plugin developer must avoid when connecting to a Model Context Protocol server. They are hardcoding tokens in headers, committing tokens to git, sharing tokens in documentation, using HTTP instead of HTTPS, storing tokens in plugin files, and logging tokens or sensitive headers. Its example of the first mistake carries an explicit warning:

```json
{
  "headers": {
    "Authorization": "Bearer sk-abc123..."  // NEVER!
  }
}
```